**Deploying the Express MCP scaffold**

The Express scaffold in the `build-mcp-server` skill (Anthropic's `mcp-server-dev` plugin) is a minimal remote streamable-HTTP MCP server written with the TypeScript SDK. It runs on any Node host, and the skill names Render, Railway, Fly.io and a VPS as examples. To containerize it, start from the `node:20-slim` image, copy the code in, then install and start the server:

```bash
npm ci
node dist/server.js
```

A server written with FastMCP, the skill's recommended Python framework, is deployed the same way with a Python base image.